**Is there a UI for seeing what my agent did?**

I just ran my first Claude Managed Agents session and I'm curious what the agent actually did along the way. Do I have to write a script against the API to find out?

**Answer:** No script is needed for that. Open the session viewer in the Claude Console, which shows what an agent did in a Claude Managed Agents (beta) session.

Other monitoring questions have their own tools. Webhooks such as `session.status_idled` notify you when a session needs attention, and an optional offline review job, in which Claude reads a session's events, flags behavior beyond what you granted. For looking at one session's activity yourself, the Console viewer is the place to go.